# Worked Example: Reading the Sample Content Tables in competitive-brief

The competitive-brief skill in the marketing plugin of Anthropic's knowledge-work-plugins repository supplies two sample tables with placeholder companies and topics. The first, the Content Audit Comparison, maps each topic or theme to the content every company has:

| Topic/Theme | Your Content | Competitor A | Competitor B | Gap? |
|---|---|---|---|---|
| [Topic 1] | Blog post, ebook | Blog series, webinar | Nothing | Opportunity for B |
| [Topic 2] | Nothing | Whitepaper | Blog post, video | Gap for you |
| [Topic 3] | Case study | Nothing | Case study | Parity |

[Topic 2] matches the first of the skill's five kinds of content opportunity: a topic competitors cover that you do not, which is a potential gap in your strategy. The reverse case, a topic you cover and they do not, is a potential differentiator to amplify.

The second table, Content Type Coverage, marks Y/N for blog posts, case studies, ebooks/whitepapers, webinars, podcast, video content, interactive tools and templates/resources. In its video row, "You" is N while Comp A, Comp B and Comp C are all Y. That fits the third kind of opportunity, a format gap that could reach new audiences. The last two kinds are audience segments competitors address that you do not (underserved audiences) and search terms they rank for that you do not (SEO content gaps).

In the brief itself, Content Gap Analysis is section 4. It follows the executive summary, the competitor profiles and 3. Messaging Comparison Matrix, and it precedes 5. Opportunities, 6. Threats and 7. Recommended Actions. That final section asks for 3-5 specific, actionable recommendations drawn from the analysis, covering quick wins to act on this week and strategic moves such as longer-term positioning or content investments.